Picture two Claude Code sessions, both started by you, where one alters code that the other depends on and breaks it. The second session needs that news mid-task, and Claude can carry a warning over from the first. Passing findings between your own sessions this way is called cross-session messaging, and it is meant for sessions you run yourself.